**Q: My project already uses a bundler. I'm assuming npm is the preferred way to pull in Zoom's web video SDK. Right?**

Yes. The Zoom plugin for Claude (partner-built, in anthropics/knowledge-work-plugins) marks NPM as the recommended installation method for the Zoom Video SDK for Web. Install the package:

```bash
npm install @zoom/videosdk
```

Then import it in your bundled code, where the default import is named `ZoomVideo`:

```javascript
import ZoomVideo from '@zoom/videosdk';

const client = ZoomVideo.createClient();
```

The plugin's web reference presents the CDN route as a fallback strategy rather than the first choice.